Two cofounders disagree about where their small engineering team should spend its effort. One wants to build the machinery that runs their AI feature in-house; the other wants to work only on what users notice. They look for how another company reasoned.

Sentry, the software monitoring platform, chose the second path when it extended its AI debugging agent, Seer, to automated fixing. Indragie Karunaratne, Sentry's Senior Director of Engineering, AI/ML, said: “We chose Claude Managed Agents because it gives us a secure, fully managed agent runtime, allowing us to focus our efforts on building a seamless developer experience around the handoff.”

The handoff is the point where Seer's diagnosis passes to the coding agent that writes the fix. Anthropic's case study identifies it as what differentiated Sentry's product, in contrast to generic agent infrastructure.